**Q: What does a header line like "14 analysis, 5 estimate, 6 judgment" mean in a trade study from Claude for Manufacturing?**

It counts the scores by basis. The trade-study-report skill specifies a header that tallies how many scores in the comparison come from analysis, how many from estimate and how many from judgment. The line "14 analysis, 5 estimate, 6 judgment." is the skill's own example, and it describes fourteen scores based on analysis, five on estimates and six on judgment. The header count is a summary that accompanies the per-score citations: in the comparison table, where each score came from is also cited, per the skill's `matrix-and-scoring.md` reference.